**Decision guide: what root-cause-capa does when evidence is incomplete or points elsewhere**

The root-cause-capa skill in the Claude for Manufacturing plugin starts from a nonconformance report (NCR) and drafts an 8D corrective action report with sections D1 to D8. Several conditions change what it instructs Claude to produce.

**Does the NCR cite a requirement?** If it does not, the 8D, the customer pack and the redaction diff are all blocked, and the user is pointed back to the `ncr-writeup` skill. The reasoning is that a nonconformance is always against a requirement. The investigation continues, producing ranked candidates and an evidence appendix that are labelled draft and blocked from the 8D.

**Can the clocks be aligned?** Time alignment is verified first, as the evidence window is assembled. If the systems' clocks cannot be aligned, Claude is to decline any correlation across them and to say which conclusions still stand.

**Does the NCR have open questions?** They are carried forward and never closed by leaving them out:

| NCR state | Treatment |
|---|---|
| Scope has `qty_suspect_is_minimum` | Printed as "at least N" in D2 and in the customer pack |
| NCR is `escape_possible` | Shipment check stays open in D3 |
| `qty_found` is null | Stays null, with its reason |

**Does the leading candidate point at purchased material?** If so, the skill raises the supplier-caused flag for Chain 5, which starts a sourcing action.